**Which capabilities go in the constructor for a Claude Code channel that replies and relays approvals?**

Three entries. A Claude Code channel (research preview) is an MCP server that pushes events into a session, and in TypeScript with `@modelcontextprotocol/sdk` it looks like this:

```ts
const mcp = new Server(
  { name: 'webhook', version: '0.0.1' },
  {
    capabilities: {
      experimental: {
        'claude/channel': {},
        'claude/channel/permission': {},
      },
      tools: {},
    },
    instructions: '...',
  },
)

await mcp.connect(new StdioServerTransport())
```

`claude/channel` registers the notification listener, `claude/channel/permission` is the opt-in to permission relay (forwarding tool approval prompts to your channel), and `tools` lets Claude discover the reply tool. Register your handlers before the `connect` call. Declare the permission capability only if your channel authenticates senders, since anyone who can reply through it can approve or deny tool use.